**Worked example: pricing and scoping a ticket-routing upgrade to Claude Sonnet 5.6**

A support team routes tickets with Claude Sonnet 5.5 on the Claude API and wants to know what adopting `claude-sonnet-5-6` involves. Anthropic launched that model on December 21, 2026, for well-scoped coding, agent, and enterprise workloads.

*Step 1: estimate the bill.* The launch price was $2 USD per MTok (million tokens) of input and $10 USD per MTok of output. The team assumes 40 MTok in and 6 MTok out each month.

- Input: 40 × $2 = $80
- Output: 6 × $10 = $60
- Total: $140

*Step 2: confirm where it runs.* At launch, Claude Sonnet 5.6, like Claude Opus 5.6, was offered on the Claude API, Claude in Microsoft Foundry, Claude Platform on AWS, Amazon Bedrock (`bedrock-runtime`), Claude Models on Google Cloud (Anthropic managed), and Claude Models on Google Cloud (Google managed).

*Step 3: find code that can break.* The router turns thinking off. Thinking is always on for Claude Sonnet 5.6, and Anthropic named disabling it as one way Claude Sonnet 5.5 code can break. Editing a conversation's system prompt, tools, or earlier messages is another. The team works through the Claude Sonnet 5.6 migration checklist before switching.

*Step 4: choose an effort level.* A second job drafts replies and never sets effort, so it has been getting the `high` default of Claude Sonnet 5.5. On Claude Sonnet 5.6 the default is `medium`. The team tests several levels and sets one explicitly.

*Step 5: fix the agent screen.* The drafting view shows thinking summaries live. On Claude Sonnet 5.6 and Claude Opus 5.6, summaries arrive after the reasoning ends, so the view needs another progress indicator.